**Knowing when Claude Code has finished and gone quiet**

To be told that Claude has answered and about a minute has passed without any typing from you, attach a script to a `Notification` hook. This works in terminal and background sessions. It stays silent if a background agent is still at work, and during a wait for a claude.ai usage limit reset; a `quota_auto_resume_*` type marks the end of a wait that ends on its own. The type to match is `idle_prompt`:

```json
{
  "hooks": {
    "Notification": [
      {
        "matcher": "idle_prompt",
        "hooks": [
          {
            "type": "command",
            "command": "/path/to/idle-notification.sh"
          }
        ]
      }
    ]
  }
}
```